**Q: Lots of people use our app, and one shared Claude Managed Agents agent works on GitHub for all of them. When I look back at what it did, how can I tell which person it was acting for?**

The vault tells you. A vault holds one end user's credentials, and when a session is created with `vault_ids`, everything the agent does against the MCP service, GitHub in your case, flows through that vault's credential. The `metadata` you set when creating the vault links it to a record in your database. With the Anthropic Python SDK:

```python
vault = client.beta.vaults.create(
    display_name="Cookbook demo user",
    metadata={"internal_user_id": "u_demo_001", "team": "engineering"},
)
```

A session created with `vault_ids=[vault.id]` is then traceable in your own systems to `u_demo_001`.